**Project delete 409 in the new projects experience**

`DELETE /v1/compliance/apps/projects/{project_id}` in the Claude Compliance API can return 409 Conflict for a project in the new projects experience, with a message that it "has sessions attached to it that this API cannot delete". Any of three conditions triggers it:

- The project holds a session that the endpoint cannot delete, such as a thread connected to the owner's computer or a thread session that another user owns or started.
- A chat is connected to the owner's computer.
- The project has more than 5,000 sessions.